**Standard formatting for Rust and Go under Claude Code**

Standard formatting in a Rust or Go codebase can be maintained by having Claude Code run the language's formatter through a hook, a command that fires automatically on an event. For Rust, which a `Cargo.toml` file indicates, the suggested hook is rustfmt on Edit. For Go, which a `go.mod` file indicates, it is gofmt on Edit. Both suggestions are rows in the quick reference of the claude-automation-recommender skill, which Anthropic publishes in the claude-code-setup plugin.